`autoSubmit` is a Boolean field inside Claude Code's `voice` setting, the object that configures voice dictation. It sends your prompt when you release the dictation key. The field applies only in hold mode, where you hold the key while speaking, and not when `mode` is `"tap"`. Voice dictation itself requires a claude.ai account.

```json
{
  "voice": {
    "enabled": true,
    "mode": "hold",
    "autoSubmit": true
  }
}
```